Every Friday a community theatre's agent updates the rehearsal schedule in Notion. The volunteer who built it on Claude Managed Agents wants two limits on the Notion key: it should reach only Notion's API, and it should travel only in request headers.

One vault credential expresses both:

```json
{
  "display_name": "Notion API key for sandbox",
  "auth": {
    "type": "environment_variable",
    "secret_name": "NOTION_API_KEY",
    "secret_value": "ntn_your-secret-here",
    "networking": {
      "type": "limited",
      "allowed_hosts": ["api.notion.com"]
    },
    "injection_location": { "header": true, "body": false }
  }
}
```

Inside the sandbox, `NOTION_API_KEY` holds an opaque placeholder. Anthropic swaps in the real key after a request leaves, for `api.notion.com` only and in headers only. The session's environment has to allow `api.notion.com` as well, and it can't be a self-hosted sandbox, where `environment_variable` credentials are unsupported.